A science writer, Salma Reid, is preparing a figure of bacterial protein relatives for an article and needs to credit the underlying data correctly. She found the relatives through Claude and wants to know whose data she is looking at and under what terms.

She used mgdb, the Claude plugin for a metagenomic protein database, and its listing explains the licensing. Data from GTDB, SPIRE and Biohub's ESM Atlas is under the CC BY-SA 4.0 license. Some data comes from the DOE Joint Genome Institute. mgdb results show the license or credit where the source is known, so Salma reads that information off each result she uses and carries it into her figure caption.